**Who changes a teammate's role in the Claude Console?**

Managing users and deciding which role each one holds is a permission of the Admin role in the Claude Console. If a teammate needs to move from User to Developer, for instance, an Admin can make that assignment. The same role also covers everything that the Billing, Developer, and User roles are able to do.